`"not_available"` is the value that usage reports from Claude Platform's legacy Usage and Cost API return in the `inference_geo` (data residency) dimension for older models. Models released before February 2026, meaning those prior to Claude Opus 4.6 and Claude Sonnet 4.6, don't support the `inference_geo` request parameter. The value also works as a filter: `inference_geos[]=not_available` on `/v1/organizations/usage_report/messages` targets those models.